A client should not resend its opening messages just because the sandbox failed to start, provided the session has an `s3_mount` or `s3_object` resource. In the beta Bedrock API of the Claude Platform, such a session keeps the messages it accepted in `initial_events`, and the session itself exists despite the failure. This follows from how Create Session (`POST /anthropic/v1/sessions`) treats a request carrying `initial_events` there: it attempts to start the sandbox without waiting for the outcome.